**Q: I heard KPMG's Todd Lohr gave a healthcare example where AI takes over from doctors. Is that what he said?**

Not quite. In his November 23, 2026 interview with Anthropic, Lohr, KPMG US Vice Chair and Head of Client Technology & Innovation, cited ambient listening, an emerging capability that can generate clinician notes directly from patient conversations. He said physicians told KPMG this type of tool could give them back hours each day, and he stressed that "clinicians remain firmly in the loop." He paired the example with a warning: the same technology can create security and safety challenges, and some people will use it for nefarious reasons. The industry, he said, needs to create a responsible, safe, and secure framework for deploying these technologies.